**Q: Does marking a project Yellow look like failure? And how do I ask leadership for help?**

The stakeholder-update skill in Anthropic's product-management plugin says Yellow is not a failure; it is good risk communication. The skill uses three status colors, Green (on track), Yellow (at risk) and Red (off track), and says they should reflect reality, not optimism. On requests for help, it wants asks that are specific and actionable. By its test, "We need help" is not an ask, while "We need a decision on X by Friday" is one. The second version names what is needed and by when.